A QA lead at a travel booking company has to test how a service holds up under failure, and afterward he must explain the results to colleagues. He wonders which part of the Steadybit plugin in the Claude marketplace handles that work, and whether anything covers the sequence of steps.

The relevant component is named `steadybit`, one of two in the plugin alongside `get-started`. The plugin's listing says that it uses the Steadybit MCP server for four jobs: exploring a system under test, assessing service reliability, designing and running chaos experiments, and explaining experiment runs. The system under test is the one being examined, which here is his booking service. His sequencing question is addressed as well, because the listing names the order of tool calls among the topics that `steadybit` covers.